Fatima's robotics team tends to postpone app updates, and several engineers work on remote build servers over SSH, where she installed Claude Code by hand. She wants to know whether old versions are a real risk and in what order to patch.

The team uses Auto mode in Claude Desktop, where a safety check reviews Claude's actions. Claude Code's built-in safety check ends on February 16, 2027, at 10 AM Pacific Time (18:00 UTC). After that, turns in Auto mode can fail on Claude Desktop versions earlier than 19.9903.1, so every device needs 19.9903.1 or later before the deadline. Order matters in her setup. Administrators who install Claude Code on SSH hosts themselves update those hosts first. Fatima therefore updates Claude Code on the build servers, then rolls Claude Desktop 19.9903.1 or later out to all of the team's laptops.